**Reusing a stored list of user IDs in the new analytics endpoints**

A Claude Enterprise team that keeps a list of tagged `user_...` IDs, for example the members of one department, does not need to convert or look them up again when moving to `/analytics/usage` or `/analytics/cost`. Those identifiers remain valid in the beta Usage and Cost Analytics API. What differs is where they go: the legacy reports read them from `user_ids[]`, and the newer API reads them from `actor_ids[]`.